**We generate a lot of output on Claude Opus 5 in fast mode. Would switching Opus versions change the bill?**

Yes, it would lower the per-token rate. Fast mode, the premium-priced option you turn on with `speed: "fast"`, costs $10 USD per million input tokens and $50 USD per million output tokens on Claude Opus 5, where it is in research preview. Claude Opus 5.5 and Claude Opus 5.6 both cost $8 USD for input and $40 USD for output.

For 1 million input tokens and 200,000 output tokens, that is $20 on Claude Opus 5 and $16 on either newer model, before any prompt caching or data residency multipliers. Claude Opus 5.6 offers fast mode on the two Google Cloud platforms. On Claude Models on Google Cloud (Google managed), Google Cloud sets fast mode prices, so these figures don't apply there.